Oona is the solo general counsel at a private company, and she has a stack of vendor contracts to audit. She could send the whole stack to an outside review platform or try it internally, and she is unsure which should come first.

The `tabular-review` skill in the corporate-legal plugin of Anthropic's claude-for-legal repository states its own position on the order. It describes itself as the in-house option for any bulk review it can handle, and its advice is "run it first, hand off the residue." For Oona, that means pointing the skill at her contracts folder:

```
/corporate-legal:tabular-review --schema .review-schema.yaml --docs ./vdr/02-Contracts/
```

Here `--schema` reuses an existing schema file and `--docs` names the document location. Whatever remains afterward goes to Luminance or Kira through the plugin's `ai-tool-handoff` skill, which exists for corpora that are too large or teams that prefer a dedicated platform.